# Worked example: attaching External Storage to a workspace

This example uses the Anthropic Terraform provider (public beta) to attach External Storage through the `inference_data_privacy` argument of `anthropic_beta_workspace`. The argument controls where the workspace's retained inference data and transcript copies go and whether Anthropic's human review applies.

```terraform
resource "anthropic_beta_workspace" "example_beta_workspace" {
  name  = "Workspace Name"
  betas = ["efs-2026-10-01"]
  inference_data_privacy = {
    safeguards_storage = {
      external = {
        external_storage_id = anthropic_beta_external_storage.example_beta_external_storage.id
      }
    }
  }
}
```

Three conditions must hold for this apply to succeed.

**The beta value.** `efs-2026-10-01` must be in `betas`. If it is missing, the apply fails and Terraform reads no value for `inference_data_privacy`.

**Enablement.** This `safeguards_storage` is `external`, so Anthropic must already have enabled the organization for External Storage. The same holds for `transcripts_storage`, while `human_review` needs the organization enabled for human review control. Without the enablement, the apply fails with a 400.

**The credential.** Use an OAuth token, or an API key that belongs to a user or a service account. An Admin API key cannot make this change. It can only set `safeguards_storage` to `none`, and only when the organization is on zero data retention and the change doesn't detach storage.

With a literal ID, the member reads `safeguards_storage = { external = { external_storage_id = "estrg_..." } }`. `transcripts_storage` takes the same form, and either member can be set alone. Detaching means setting the member to `{ internal = {} }`; with zero data retention, set `safeguards_storage` to `{ none = {} }` instead. Both an attach and a detach take effect some time after the apply.